**I'm new to automated review tools. When Claude Code's Code Review spots a bug in my pull request, what does it actually tell me?**

Each issue that Code Review reports is called a finding. Anthropic says that in the generally available version, announced on October 15, 2026, findings are clear and concise and cover three things in a few sentences: what the problem is, what triggers it, and how to fix it. Anthropic also claims that this release finds more of the bugs that matter, and that Code Review has become sharper since the research preview at catching bugs that would otherwise reach production.